**Headers on a Get Cost Report request**

`Authorization` and `anthropic-version` are the two headers in Anthropic's example request to Get Cost Report (`GET /v1/organizations/cost_report`), the legacy Claude API endpoint for daily organization costs. `Authorization` authenticates the call by carrying the API key as a bearer token, and `anthropic-version`, an optional header on this endpoint, is set to `2026-10-21`.

```bash
-H 'anthropic-version: 2026-10-21' \
-H "Authorization: Bearer $ANTHROPIC_API_KEY"
```

Because this endpoint is part of the legacy Usage and Cost API, new integrations should use `GET /v1/organizations/analytics/cost`.